**Starting an agent run over HTTP in the copilot-kit-ag-ui demo**

To send a user message such as "hi" to the finance agent in Anthropic's copilot-kit-ag-ui demo (claude-quickstarts repository), a client posts JSON in AG-UI form, which the server hands to its AG-UI adapter:

```json
{"threadId":"t1","runId":"r1","messages":[{"id":"m1","role":"user","content":"hi"}],"state":{},"tools":[],"context":[],"forwardedProps":{}}
```

Here `state` and `forwardedProps` are empty objects, `tools` and `context` are empty arrays, and the single message has an `id`, a `role` and `content`. The route that accepts this body is `POST /api/copilotkit/agent/financial-assistant/run`.